**Fixing `Invalid regex in pattern field: ...`**

`Invalid regex in pattern field: ...` is a request-time error from the Claude API, where `...` is text that varies. It is raised when the `pattern` of a strict tool (a tool with `strict: true`) contains a lookahead, a lookbehind, or a syntax error. Remove every lookahead and lookbehind from the expression, and correct any syntax errors.